**`secret_store`: opting out of database storage**

`secret_store` is an optional block in the settings file of a self-hosted Claude Managed Agents server. It selects an external home for the secrets of vault credentials, the credentials that agents use and that are saved in a Managed Agents vault. The block can name AWS Secrets Manager, Google Cloud Secret Manager, Azure Key Vault or HashiCorp Vault. If the settings file has no such block, the server falls back to its default and keeps those secrets in its own database.